**Getting past a full Claude Tag Bundle without deleting anything**

Deleting first is one way out when a Bundle is full, but the Claude Tag API (in beta, for Claude Enterprise organizations only) leaves a second option for each limit. A credential that doesn't fit can go in another Bundle. A host that would need a new domain entry, an item that allows or blocks hosts, can join an existing entry whose action, ports, methods, and paths are the ones you want. The first option answers `credential_limit_exceeded`, and the second answers `domain_limit_exceeded`.